The `state` field of an organization webhook endpoint in the Claude API (beta) says whether deliveries are sent to that endpoint. Its type is `BetaOrganizationWebhookEndpointState`, with exactly two values, `"enabled"` and `"disabled"`. The field appears on each `BetaOrganizationWebhookEndpoint` object returned by `GET /v1/organizations/webhooks`, a call that needs the header `anthropic-beta: webhooks-2026-10-07`. This excerpt of one object shows a disabled endpoint:

```json
{
  "id": "id",
  "state": "disabled"
}
```